During code review of a chess-coaching app, a teammate leaves a curious comment on the change that reuses the opening-theory notes between requests: "Does this alter how the API treats our text?" The author wants to give an accurate reply.

The change enables prompt caching, which lets the Claude API resume from a stored prompt prefix. Its status for zero data retention (ZDR) is Eligible, with one qualifier that the reply should include: restrictions apply to Covered Models. The data handling applies to the `/v1/messages` endpoint.

Eligibility covers both styles, automatic caching with a top-level `cache_control` and explicit breakpoints on content blocks. Anthropic does not store the raw text of prompts or Claude's responses unless a model's own data retention requirements apply, or where needed to comply with law or combat misuse.